**Commands not received on the Zoom Video SDK command channel**

When custom commands never reach other participants, the partner-built Zoom plugin's Windows Video SDK example attributes the problem to a command channel that is not connected. Its remedy is to hold back all sends until the app's delegate, the object that receives SDK callbacks, is told that the connection succeeded. That signal is the callback `onCommandChannelConnectResult` arriving with `isSuccess` equal to `true`:

```cpp
void onCommandChannelConnectResult(bool isSuccess) override {
    if (isSuccess) {
        // Now safe to send commands
    }
}
```